Every signal mentioned in a drafted outreach message has to have been returned by one of two places: Common Room or web search. Anything else must never be referenced. A related limit applies to sending. Claude normally offers to enroll the contact in an outreach sequence after drafting, but it is told to withhold that offer when there is no real hook, meaning a concrete reason for the message drawn from the signals. Both limits are written into compose-outreach, a skill in the partner-built Common Room plugin of the anthropics/knowledge-work-plugins GitHub repository.